**`additionalContext` for `PostToolBatch`**

In a Claude Code `PostToolBatch` hook, which runs after all tool calls in a batch have resolved, `additionalContext` is a context string for Claude. It is injected once, before the next model call. The hook returns it inside `hookSpecificOutput`, in addition to the JSON output fields available to all hooks:

```json
{
  "hookSpecificOutput": {
    "hookEventName": "PostToolBatch",
    "additionalContext": "These files are part of the ledger module. Run pytest before marking the task complete."
  }
}
```